"If my agent hands work to helpers, what exactly are those helpers, and can they keep creating helpers of their own?" The question comes from someone building a civic newsletter that summarizes meeting minutes from eight town councils each week.

In a Claude Managed Agents (beta) multiagent session, the roster is the list of agents a coordinator may delegate to. Putting `{"type": "self"}` in that list lets the coordinator give self-contained sub-tasks, such as one council's minutes, to copies of itself and then merge their reports into the newsletter.

A copy runs with the coordinator's model, system prompt and tools. It lacks one thing: the ability to delegate further, so delegation stops at the copies. Each copy works in its own thread with a fresh context window, and only its report returns to the coordinator. All of them share the session's container and filesystem.